**Resuming a session that stopped sending**

After a long exchange with other sessions, a Claude Code session can pause its outgoing messages. The fix is a prompt from the user, typed in the paused session itself, after which sending resumes. The pause is recognizable from the result of Claude's `SendMessage` tool, which begins `Not delivered: this session keeps answering other sessions`. It differs from a result beginning `Not sent`, which appears when a cloud or other-machine session is listed as `can't receive cross-session messages`. The pause is one of the limits of cross-session messaging.